**Case study: two jobs, two tool configurations in Claude Managed Agents (Python SDK, `beta` namespace)**

A developer receives two requests. The first asks for an agent that searches for recent articles on a topic and reads them. The second asks for "a helper for whatever comes up."

The first description plainly depends on the web, so `web_fetch` and `web_search` are switched on. Both tools belong to the built-in toolset, which is one object in the agent's `tools` list: `type` identifies it, `default_config` holds the defaults, and `configs` adjusts single tools by name.

```python
import anthropic

client = anthropic.Anthropic()

researcher = client.beta.agents.create(
    name="Article Researcher",
    model="claude-opus-5-6",
    system="You find and summarize articles.",
    tools=[
        {
            "type": "agent_toolset_20260401",
            "default_config": {"enabled": True, "permission_policy": {"type": "auto"}},
            "configs": [
                {"name": "web_fetch", "enabled": True},
                {"name": "web_search", "enabled": True},
            ],
        },
    ],
)
```

The second request is open-ended, and an open-ended or general-purpose job does not justify web access. Its agent uses the same toolset with `"enabled": False` on both entries, and the developer tells the requester how to turn them on later.

Both agents carry the `auto` permission policy, so either may stop on a tool call and wait for approval. The application replies from the loop that streams session events. The research job runs with no one at the screen, so its reply to a paused call is `deny`. Approving every paused call with a blanket `allow` is ruled out for both jobs.

A week later, one research run needs a different system prompt. The agent object owns `model`, `system` and `tools`, but a session can supply other values through the `agent_with_overrides` form of its `agent` parameter. Those values last for that session alone.